**Does `"drop_block"` wipe all thinking on every turn?**

*With Claude Opus 5.5 on the Claude API, do I lose new reasoning too while this is on?*

That depends on how often your code changes earlier content. The beta setting `thinking.block_binding.prefix_mismatch_behavior: "drop_block"` (header `anthropic-beta: thinking-binding-controls-2026-08-01`) removes only blocks that fail the preserved-thinking prefix check.

Suppose a single change invalidates thinking blocks 1 and 2. Every later request drops those two, while block 3, produced afterward, is kept, and so is block 4.

If your code alters something each turn, every turn loses the thinking of the turns before it, and the extra cost recurs each time. Evaluate on your own workload before depending on the setting.